An engineering lead at an industrial software firm has years of sensor data in place and wonders how long it might take to let a language model reason over it without rebuilding everything. Presien, a physical AI company serving construction and mining, offers one reference point. It connected its existing data infrastructure to Claude on the Claude Platform through MCP, using an MCP server that lets Claude reach Presien's data and call its tools. The connection extended /loop, Presien's agentic intelligence platform, which reasons over live worksite data around the clock and surfaces risks before they become incidents. Anthropic's case study reports that the MCP server integration was built in weeks, on top of the data infrastructure Presien had already spent six years developing.